A fantasy-football assistant answers each player-stat lookup the moment the agent asks. Its log then shows a notice that the session needs action on that same lookup, and the developer worries that the answer was sent too early.

It wasn't. Claude Managed Agents (beta) lets an app send `user.custom_tool_result` for an allowed call as soon as the `agent.custom_tool_use` event arrives, with no wait for `session.status_idle`. A custom tool is one that the app runs itself.

The notice is expected too. In a session without async tools, the session still emits `session.status_idle` with a `requires_action` stop reason for the call, and the client can ignore it. If the assistant did respond again, the server would accept the second result for that call, but the second result would have no effect. Resending is therefore no way to correct a stat that was already returned.